Standalone Claude Design, at claude.ai/design, has closed. If your repository synced there, point Claude Code's `/design-sync` command at the artifact your design system moved to. Open Design systems settings at claude.ai/settings/design-systems, select the design system, and copy the artifact's link. If someone else owns it, ask to be made an editor. Run `/design-sync`, and give the link when Claude asks where to sync. The sync's changes to the artifact can't be undone, so check the files listed before confirming.